# Case study: a coding agent at `xhigh` effort moves to Claude Fable 5.2

Consider a hypothetical team whose agentic coding product fixes failing tests. It runs on Claude Fable 5.1 at `xhigh` effort and uses the advisor tool, a beta feature in which the executor (the model doing the work) consults a second model, the advisor. Both roles name `claude-fable-5-1`.

**First attempt.** The team changes the executor to `claude-fable-5-2`, leaves the advisor alone, and gets a 400 error. Executors on Claude Fable 5.2 or Claude Mythos 5.2 take just two advisor values, `claude-fable-5-2` and `claude-mythos-5-2`; Claude Fable 5.1 and Claude Mythos 5.1 advisors are rejected. The team updates the advisor's `model`, and does so in new conversations, since that field is part of `tools` and editing it mid-conversation invalidates earlier thinking blocks.

**A cost question.** Claude Fable 5.2 has lower token prices, but the team doesn't assume cheaper sessions. In an agentic coding product at higher effort levels such as `xhigh` and `max`, Anthropic saw Claude Fable 5.2 start subagents to review its own work, which Claude Fable 5.1 did not do on the same tasks. Subagents can make up a large part of a session's cost.

**A tempting shortcut.** One engineer proposes adding "answer directly without deliberating" to the system prompt. Claude Fable 5.1 usually follows that wording, but in Anthropic's testing Claude Fable 5.2 went on thinking at `medium` effort and above. Such lines should be removed and the effort level lowered instead.

**Resolution.** The team repeats its effort sweep (a comparison of effort levels on its own evals), records fresh cost and latency baselines, and reviews the system prompts, skills and other instructions it had designed for earlier models.